What does this person do, what do we have in common, and who do we both know? Those are the questions covered by deep research on one individual ahead of meeting them, drawn from the information held in Bondery. Within the Bondery plugin in the Claude marketplace, the skill that does this work is get-to-know, and it is read only.